Overreaching describes a local Model Context Protocol (MCP) server that asks for a broad root directory in order to do a narrow job. The root directory here is the top of the file tree that the server is granted. Breadth of that kind is a reason for suspicion. There are two responses: grant the server a narrower directory than it asked for, or pick a different MCP server.